The manager of a landscaping company has an interview guide that his crew leads already know how to use. He asks Claude to adapt it for a new role and wants to know which version wins when his layout differs from the standard template.

His version wins. The job-post-builder skill in Anthropic's Small Business plugin keeps a reference file for each phase of its work, such as the job post, the interview guide and the offer letter. Its rule for working from a user's existing document reads: "The user's format is the source of truth. The reference file is a checklist, not an override."

In practice, the skill tells Claude to map his guide's sections against the matching reference file to see what is missing. Claude raises those gaps in one question before writing and adds the missing parts only if he confirms.